**What's the smallest Python script that shows my credentials reach Claude's WIF admin endpoints? I don't want to create anything yet.**

List the service accounts, which are the non-human identities that federated tokens act as in Workload Identity Federation (WIF). Build the Anthropic Python SDK client with no arguments:

```python
import anthropic

client = anthropic.Anthropic()

for service_account in client.organization.service_accounts.list():
    print(service_account.id, service_account.name)
```

No token appears in the code. The SDK sends the access token that it finds in `ANTHROPIC_AUTH_TOKEN`, and that token must carry the `org:admin` scope. In an automated workload configured for federation, the SDK instead exchanges the workload's identity token itself. Unset `ANTHROPIC_API_KEY` first, because the SDK uses the key rather than the token while that variable is set.